**Troubleshooting: a developer's Claude Code activity is missing from the Claude Code Analytics API**

*Symptom:* someone used Claude Code, but a request to `/v1/organizations/usage_report/claude_code` returns no record for them. Check these causes in order.

**1. The activity is too recent.** Data typically shows up within 1 hour after the activity completes. Responses also leave out anything that is not yet older than 1 hour, so that pagination results remain consistent. Wait and query again.

**2. The request asks for the wrong day.** Every date in this API is UTC. The `starting_at` parameter takes YYYY-MM-DD format, means UTC midnight of that date, and returns that single day only. Work done late in the evening west of UTC can belong to the next UTC date, so try the neighboring day.

**3. The developer signed in with a subscription.** Usage from a sign-in with a Claude subscription plan, such as Pro, Max, Team, or Enterprise, is attributed to the person's claude.ai organization. The Claude Code Analytics API does not return it, however long you wait. For Claude Enterprise organizations, the Claude Enterprise Analytics API reports that activity. It is not available on other plans.

**4. The deployment is not covered.** Only Claude Code usage on the Claude API is tracked. Activity through any other Claude Code deployment does not appear in these responses.

The first two causes are fixed by changing when or what you query. The last two mean the records are outside this API's scope.